**The verdict in the orchestration mode example**

The verdict is a verifier subagent's judgment of a first-wave result, with a summary of the form `refuted: <why>` or `confirmed: <why>`. In Anthropic's Python orchestration mode example for the Claude API, the verdict does not replace the result it judged. Both are returned to the orchestrator, the main agent loop that called the `Workflow` tool, so that it can weigh the original result and the verdict together.